Users who want more natural, polished language in what they write can have their text rewritten by Claude on a consumer AI platform serving South Korea and Japan. Co-founder Djay Lee attributed the effectiveness of this to Claude understanding context and keeping hold of it, without naming a model version. Rewriting is the productivity use of Claude at WRTN, according to Anthropic's customer case study on that company.